**Opening and closing a Zoom Windows SDK authentication program**

A C++ program that authenticates with Zoom's Windows SDK has setup lines at the start and teardown at the end. The example in the Zoom plugin, part of Anthropic's `knowledge-work-plugins` repository, opens by including three Windows and Zoom headers alongside standard ones and by bringing in the SDK's namespace:

```cpp
#include <windows.h>
#include <zoom_sdk.h>
#include <auth_service_interface.h>

using namespace ZOOM_SDK_NAMESPACE;
```

For teardown, `main` releases the auth service before shutting down the SDK itself, calling `DestroyAuthService(g_authService)` and then `CleanUPSDK()`.